Hana hard-coded a ten-minute expiry for everything her client stores from its servers. It was a guess, and she has seen the agent work from an old tool list minutes after a server announced a change.

The Model Context Protocol (MCP) gives clients better guidance than a fixed number. Each list result, such as `tools/list`, carries two hints, `ttlMs` and `cacheScope`. So does each `server/discover` result and each `resources/read` result. A client should follow these hints as the MCP specification's caching utility defines them.

One rule explains the bug she saw. The TTL, or time to live, is not a guarantee that a list stays valid for that long. As soon as a `list_changed` notification arrives, the client should treat its cached list as stale, even if the TTL has not yet expired. Hana can drop her constant, read the hints, and invalidate on that notification.